**Who controls Cowork access at work?**

*My company has Claude on a business plan and I want to use Cowork for scheduled tasks. Who decides whether I get it?*

On Claude Team and Enterprise plans, admins control access to Cowork, so your admin is the person to ask. The settings are covered in the guide "Manage Cowork on Team and Enterprise plans (Legacy)". Scheduled tasks are available on both plans, as they are on Pro, Max, and Ultra. Extra conditions apply on the legacy layout, where your message box shows **Chat** and **Cowork**: scheduled tasks on web and mobile are in beta on Team plans, and on Enterprise plans an owner needs to enable Cowork there first.